**Q: Built-in web tools or my own MCP server for giving self-hosted Claude Managed Agents web access? What decides it?**

The deciding question is who has to control the search queries and URLs. If they must stay under your control, give agents web access through your own MCP server instead of the built-in tools.

The built-in `web_search` and `web_fetch` tools run through your inference provider. Their queries and URLs can carry text from a session to the provider's search service and to the sites that an agent reads. Domain lists don't change that for searches, because each query still goes to the search service.

Without that requirement, the built-in tools suit agents that research a topic or read current documentation. They are off by default on a self-hosted server, so you need to turn them on.